Anthropic's Code Modernization Playbook organizes code modernization around three pillars, which it describes as interconnected changes. Architecture transformation concerns how systems are structured. Technology stack modernization concerns which technologies power those systems. Development practice evolution concerns how people work with them. The playbook says that teams which modernize their code successfully tend to focus on these three changes.